**My desktop class has typing methods left over from a prototype. This job won't use them, so I can skip the approval callback, right?**

Only if you turn those tools off. In the beta computer toolset for the Python and TypeScript Claude SDKs, every computer tool that your driver implements is on by default, whether or not your prompt calls for it. A driver that implements `type`, `key`, or `hold_key` needs a `confirm` callable, the function that approves or refuses each call. Without one, the constructor raises a configuration error.

You have two ways past it. Use `configs` to turn those keyboard tools off, or pass the callable when you construct your driver class, `MyDesktop` here:

```python
desktop = MyDesktop(display, confirm=confirm)
```

With no `confirm` at all, the SDK runs every call, including every click.